**Runbook review: a colleague's draft for a second Claude Enterprise MCP tunnel install**

A colleague drafted steps for adding a second cluster, "west", to an MCP tunnel in Claude Enterprise that already runs on a cluster called "east". Each cluster would hold its own install of the tunnel stack. The draft read:

> 1. Reuse east's connect token in west, so we manage only one token.
> 2. Get west a setup token, as we did for east, so each cluster has its own CA.

**Comment on step 1.** Change this to a new connect token for west. The recommended practice for a tunnel with several installs is one connect token per install, not one token spread across clusters or hosts. A shared token also complicates removal: when an install that shares its token leaves, the token has to be kept during the removal and then replaced on the install that remains.

**Comment on step 2.** East was set up with a setup token, which added one certificate authority (CA). Doing the same for west adds a second, and two is the most CAs that a tunnel can hold. Both places would be taken, with none free for a CA replacement. Sharing your own CA between east and west avoids that.

**Summary for the author.** The draft shares the credential that should be separate and separates the one that should be shared. Reverse both choices: a distinct connect token in each install, and your own CA used in common by the clusters.